**Why one session link opens and another doesn't**

Marcus, a finance analyst, receives two claude.ai links from a colleague. Both point to work Claude did in Slack. The one from the public #general-ops channel opens. The one from the private #budget-review channel, which he isn't in, shows a not-found page, although he uses the same account for both.

Claude Tag (Claude in Slack) ties session visibility to the channel type. For accounts in the Claude organization paired with the workspace, any workspace member can open a session from a public channel. A session from a private channel opens only for members of that channel and for the person who started it. Marcus is neither, and people without access see not-found rather than a permission error.

His account is already the right one, since the public link opened. The fix is to ask to be added to the private channel.